Before an exam period, a university IT lead wants plugins on lab machines to stop changing by themselves in local Code sessions of Claude Desktop on third-party (3P). Any one of three managed configuration keys does this, and she chooses by side effect:

- `disableAutoUpdates` set to `true` also stops Claude Desktop's own updates.
- `disableNonessentialTelemetry` set to `true` also stops product analytics and Claude Code's other nonessential requests to Anthropic.
- `userPluginMarketplacesEnabled` set to `false` also hides every marketplace that the organization didn't provision, and the app stops loading plugins from those marketplaces.

Since she wants the app itself to keep updating and students to keep their marketplaces, `disableNonessentialTelemetry` suits her. If the lab already uses the Restricted or Locked down profile, at least one of the three keys is set. A user can still turn the updates back on with `FORCE_AUTOUPDATE_PLUGINS` in their own Claude Code settings.